A computer science student contributing to an open-source project has installed an AI code review plugin in Claude Code. He is unsure what setup remains and whether he must learn special commands before it does anything.

The plugin is Greptile, the AI code review agent for GitHub and GitLab, listed on the claude.com marketplace. One step comes first: he has to set up his Greptile API key. After that, he uses the plugin through natural-language prompts, which are ordinary sentences typed into Claude Code. Greptile's listing suggests four to try:

- "list my open pull requests"
- "show me the Greptile review for PR #42"
- "search for comments about error handling"
- "trigger a new code review on my current branch"

In the second prompt, PR stands for pull request. The four examples cover listing pull requests, reading a review, searching Greptile's feedback and starting a new review.